**`command`, `path` and `old_path` in memory tool calls**

`command` is a field in the input of a call to the Claude API memory tool (`memory_20250818`). The commands a client implements are `view`, `create`, `str_replace`, `insert`, `delete` and `rename`. The Python logging helper in the Claude Cookbook context engineering example (March 20, 2026) prints the command next to its target, which it takes from `path`, or from `old_path` when `path` is absent:

```python
if name == "memory":
    cmd = tool_input.get("command", "?")
    path = tool_input.get("path", tool_input.get("old_path", ""))
    return f"{cmd} {path}"
```